The Taktile connector, a Claude marketplace plugin that brings a Taktile workspace into Claude, lists tools under the `ai__` and `audit__` prefixes in addition to its agent and Case Management tools. The three names are:

```
ai__get_quotas
ai__list_models
audit__list_events
```

Two of them fall in the `ai` area and one in the `audit` area. The tool `ai__list_models` is a separate entry from `agents__list_models`, which the connector also lists.